**Claude Fable 5.2 and Mythos 5.2 thinking blocks**

Claude Fable 5.2 and Claude Mythos 5.2 emit thinking blocks that no model released before them can read. If a transcript containing those blocks is replayed to an earlier model, the Claude API drops the blocks on that request. A dropped block changes the messages portion of the prompt cache from its position onward, and there is no cache-preserving form that prevents this.